A high school economics teacher is preparing a lesson on how growth, prices, jobs and interest rates relate to one another. He wants actual figures for his students rather than invented examples, and he would like to gather them while drafting the lesson with Claude.

Although the Alpha Vantage MCP Server is presented mainly as a provider of stock market data, it also supplies economic indicators. The Claude marketplace listing names GDP, CPI, inflation, unemployment, treasury yields and the federal funds rate as examples. These map onto his four topics: GDP (gross domestic product) for growth, CPI (consumer price index) and inflation for prices, unemployment for jobs, and treasury yields and the federal funds rate for interest rates. He can add the server from its marketplace page on claude.com.